An operations lead at a staffing firm is asked to approve linking the company's customer database to Claude. She has two questions: will Claude only view the records or also change them, and what decides how far it can reach? The database is Salesflare, the firm's CRM (customer relationship management system).

The Salesflare connector for Claude does both reading and writing. Its marketplace listing states: "This connector can read and write CRM data according to the permissions of the connected Salesflare user." The limit is therefore set by the Salesflare user who is connected, and Claude's access through the connector follows that user's permissions. To judge the connector's reach, she looks at which Salesflare user will be connected and what that user is permitted to read and write in Salesflare.